**Can someone show a before and after of thinking being stripped from a conversation?**

Take a model whose default is to keep only the turn in progress, such as Claude Haiku 4.5 on the Claude API. You send this, where a cache breakpoint marks content for prompt caching:

```text
User:      What's the weather in Paris?
Assistant: [thinking 1] [tool_use]
User:      [tool_result, cache breakpoint]
Assistant: [thinking 2] [text]
User:      [text, cache breakpoint]
```

The last user message is text, not a tool result, so the API processes this instead:

```text
User:      What's the weather in Paris?
Assistant: [tool_use]
User:      [tool_result, cache breakpoint]
Assistant: [text]
User:      [text, cache breakpoint]
```

Both `[thinking 1]` and `[thinking 2]` are gone, and the prompt cache misses starting where `[thinking 1]` stood.